**Spelling changes for GitLab, CLI and SHA in the Anthropic Java SDK**

Several SDK names were respelled on 2026-12-14 so that GitLab, CLI and SHA are written the way each SDK language spells them. In the Anthropic Java SDK this came with version 3.22.0. The SHA change touched `sha` on the beta Managed Agents commit checkout, plus two plugin marketplace fields, `commit_sha` and `last_sync_read_sha`. The other two changes covered the names for the `cli` component type and the `gitlab` marketplace source.